**Questions and answers on job-side work with the Teamtailor plugin for Claude**

*What can the plugin change on a job posting?*
It can update a Teamtailor posting with screening questions, with required skills and traits, and with interview kits. Its Claude marketplace listing calls this "everything a recruiter needs to keep candidates moving toward an offer."

*Which tools match those three updates?*
The listed tools include `add_job_question`, `add_job_skill_or_trait` and `add_job_interview_kit`. Questions themselves are handled by `create_question`, `get_question` and `archive_question`.

*How does a recruiter look at a job before changing it?*
The plugin offers `get_job` and `get_job_pipeline`. In conversation, the listing suggests requests such as "Which jobs are actively hiring right now?" and "Show the hiring pipeline for the Backend Engineer role".

*Do the suggested requests cover candidates as well?*
Three of them do. They are "Summarize the candidates in the interview stage", "Who applied this week?" and "Move Anna to the next stage and tag her as top-candidate".

*Can it retrieve meetings?*
Two tools do so, `get_meeting_event` for the meeting and `get_meeting_event_transcript` for its transcript.

*What is available for follow-up tasks?*
Todos are managed through `create_todo`, `complete_todo` and `delete_todo`.

*Is there a way to see how the account is organized?*
The tools `list_departments` and `list_custom_fields` list the account's departments and custom fields.